**Q: My app built on the TypeScript Agent SDK checks `stderr` on Bash tool results to catch command errors, but the error text never shows up there. Is this a bug?**

No, the field means something different from what its name suggests. In `BashOutput`, the result type of the `Bash` tool, `stdout` carries the command's stdout and stderr merged into one interleaved stream. Whatever the command wrote to its error stream is therefore in `stdout`.

The `stderr` field carries only notices that the tool itself adds, such as a shell working-directory reset. It does not contain the command's stderr.

```typescript
import type { BashOutput } from "@anthropic-ai/claude-agent-sdk/sdk-tools";

function show(out: BashOutput) {
  console.log("command output (stdout and stderr):", out.stdout);
  console.log("tool notices:", out.stderr);
}
```